**`anthropic-version` and `anthropic-beta` on the Bedrock thread stream**

`anthropic-version` and `anthropic-beta` are the optional headers of the Stream Session Thread Events endpoint (`GET /anthropic/v1/sessions/{session_id}/threads/{thread_id}/stream`) for Claude Managed Agents, a beta on Amazon Bedrock. `anthropic-version` takes a string, and `anthropic-beta` takes an array of `AnthropicBeta`. Anthropic's example request passes them to curl with these values:

```bash
-H 'anthropic-version: 2026-10-21' \
-H 'anthropic-beta: managed-agents-2026-04-01'
```